# Troubleshooting: quick entry on Mac does nothing, or collides with another app

Quick entry is the Claude Desktop feature for macOS that opens a Claude text box from any app. It has two shortcuts: the quick access shortcut (double-tap Option by default) and the optional voice shortcut for dictation.

**Symptom: double-tapping Option opens nothing.**
Check whether Claude Desktop is running. Quick entry depends on it, although the app can stay in the background and its window doesn't have to be showing. Also confirm the Accessibility permission, which quick entry requires, in System Settings > Privacy & Security.

**Symptom: the feature is missing on a Windows PC.**
This is expected. Quick entry is currently limited to macOS users; Claude Desktop remains usable on Windows, just without quick entry.

**Symptom: another application uses the same keys as the quick access shortcut.**
Open Claude Desktop and go to **Settings > Desktop app** (in the older Settings layout, **Settings > System**, under **This computer**). Next to **Quick access shortcut**, switch from double-tap Option to Option + Space, or define a custom keyboard shortcut that none of your other applications claim.

**Symptom: Caps Lock starts dictation when you wanted capital letters, or the voice shortcut clashes with another app.**
Enabling the voice shortcut with Caps Lock takes over that key. On the same settings page, use the dropdown next to **Voice shortcut**. It offers three choices: Caps Lock, a custom keyboard shortcut, or disabling the shortcut entirely. Pick a custom shortcut if you still want dictation, or disable it if you don't.